At a regional retailer, developers now finish features in an afternoon with AI help, yet releases arrive no sooner. Tomás, the delivery lead, sees work waiting for requirement sign-offs, then waiting for QA, then waiting for reviewers.

Claude Academy's AI-native SDLC playbook starts from this mismatch. SDLC stands for software development lifecycle, the process that takes software from idea to production. The playbook observes that organizations have started using AI to write code at a speed unthinkable a year earlier, while the processes around the code haven't changed at the same pace. It therefore looks beyond code generation and covers Plan, Design, Build, Test, Deploy and Maintain. Tomás can find the stage where his queue is longest, compare his current practice with the AI-native version supported by Claude, and begin with a play (one of the playbook's modular units) from that stage.